# Retrieval Augmented Generation with Claude

Retrieval Augmented Generation, usually shortened to RAG, is a technique for asking Claude questions about large documents. The documents are first broken into smaller pieces called chunks. When a question arrives, the application passes Claude only the chunks that are most relevant to it, and the rest of the document stays out of the prompt.

The technique addresses a delivery problem. An 800-page financial report may well contain the answer to a user's question, but Claude can only help if the relevant content reaches it. The difficulty is getting the right information to Claude without hitting limits or degrading performance. RAG handles this by extracting just the sections that matter for the specific query.

Three benefits concern focus and reach. Claude can concentrate on the most relevant content alone. The approach scales to very large documents and to several documents at once. It also works across whole document collections, so it is not confined to single files.

These benefits come with added complexity, which the developer has to manage. Two components are required that a single-prompt application does not have. The first is a preprocessing step that splits the documents into chunks before any question is asked. The second is a search mechanism that looks through those chunks and finds the ones that bear on each question. A RAG application for the financial report therefore needs both a way to divide the report into pieces such as "Risk Factors" and "Balance Sheet" and a way to select among those pieces.